"Can view" is an admin permission level in Claude Enterprise custom roles that grants read-only access to an administrative area. The member sees the same pages and settings as a person who manages that area, except that every control is disabled or displayed as read-only. It is intended for compliance reviewers, finance auditors, security teams, and anyone else who has to see the configuration without altering it. Analytics departs from this pattern, because its "Can view" level is not read-only.